**Q: Text blocks in Claude's Messages API: which fields exist, and can the text be empty?**

A text content block, named `TextBlockParam`, has `type: "text"` and a `text` string. The string has a minimum length of 1 character, so an empty value doesn't meet the requirement. A minimal block looks like this:

```json
{"type": "text", "text": "Hello, Claude"}
```

Two more fields are optional. `cache_control` creates a cache control breakpoint at this content block, and `citations` holds an array of citation objects. Each of those two can also be `null`. The block goes inside a message's `content` array in a `POST /v1/messages` request.